The Trusted AI framework is KPMG's approach to responsible AI, and KPMG US Vice Chair Todd Lohr described it in November 2026 as foundational to how the firm innovates. According to Lohr, it includes rigorous testing, ongoing monitoring, human oversight, and independent assurance. These measures are meant to help ensure that AI systems remain transparent, reliable, and aligned to their intended purpose.